**Our team has only a short incident history. Which incidents does the oncall-kit test its playbooks on, and can we still do it?**

You can. In Phase 3 (Validate), the `oncall-setup` skill in Anthropic's oncall-kit tells Claude to hold out 5–10 resolved incidents that were not used in Phase 1, the phase that mines past incidents into draft playbooks. When history is thin, Claude may use the most recent incidents instead, and it has to say so. The held-out set should span the failure classes and include page-severity incidents where they exist. If your team has none of those, the results file must state that the paging dimension is untested.